Check a cross-organization key's scopes before deciding who creates or deletes it on admin.claude.com under Centralized Management. A key that works across all organizations under the parent and holds nothing but group scopes can be handled by either a parent organization owner or a parent organization admin. Once Compliance API scopes are involved, the task requires a parent organization owner.